J.Crew's Style Advisor, an AI stylist that uses Claude and launched on November 12, 2026, lets a customer start with one item and get suggestions for the pieces that complete the look. Customers can also say where they are going, whether a vacation, a holiday party or a wedding, and get recommendations for that occasion.